Typing "review this code for security issues" again and again wastes time and means remembering which phrasing worked. In Claude Code, a prompt like that can be saved once as a markdown file under `.claude/commands/` and invoked by its file name, with `$ARGUMENTS` or numbered placeholders such as `$1` and `$2` passing in particular files or parameters:

```
.claude/commands/performance-optimization.md
/performance-optimization
```

The first line is the saved file and the second is the command it provides in any conversation. Anthropic's November 25, 2025 CLAUDE.md guide calls these custom slash commands.